**Q: I want to compare compaction, clearing and memory on my own agent. Do I have to write a separate loop for each strategy?**

No. The Claude Cookbook notebook on context engineering (published March 20, 2026) uses one Python function, `run_research_session`, for every configuration:

```python
def run_research_session(
    initial_prompt: str,
    *,
    context_management: dict | None = None,
    betas: list[str] | None = None,
    memory_handler=None,
    max_turns: int = 12,
    label: str = "session",
    verbose: bool = True,
) -> SessionResult:
```

Leave `context_management`, `betas` and `memory_handler` unset and you get a baseline run with no context management. Supply them to run compaction (summarizing a long conversation), tool-result clearing (dropping old, re-fetchable tool output) or memory (notes kept in persistent external storage). All four kinds of run share the same loop code, and `max_turns` defaults to 12.